**Test plan for late results on Messages API message threads**

Before shipping a Claude integration that combines async tools with message threads (beta, header `message-threads-2026-08-12`), cover the cases below. A thread keeps the conversation on the server, and a continue request adds only new messages. A late result reports an async call that finished after the conversation moved on, and a running result is sent while the call is still in progress.

1. **Ordering.** Build a continue request from a late result plus a user comment. Assert that the result is in the request's first message and that no text precedes it there.

2. **Rejection on a fresh thread.** Stub a 404 with `error.details.error_code` set to `thread_not_found` immediately after a successful turn. The code must replay the full conversation in a new create request instead of treating the error as impossible. Real threads can return it right after use.

3. **A thread that never takes late results.** Stub the same 404 for every continue request that carries one. Some threads do not accept late results at all and reveal this through nothing except that error, so the code cannot check in advance.

4. **Helper failure before a response.** If the integration uses the SDK's thread helper, make a call fail with an API error before any response begins. The helper discards the messages from that call, so assert that the application submits the late result again.

5. **Helper replay contents.** Force the helper to replay and inspect the outgoing request. Running results and late results should match what the application first sent, because the helper resends them as they were.